**There's an error callback in an older iOS sample for the Zoom Contact Center SDK. Since it's in sample code, it must still be current, right?**

Not necessarily. The partner-built Zoom plugin for Claude, in the anthropics/knowledge-work-plugins repository, notes in its contact-center samples validation summary that a deprecated iOS error callback still appears in older samples and docs. Appearing in an older sample or doc therefore doesn't show that a callback is current. The plugin's advice for such conflicts is to go by the current official docs first, then the current platform API reference, then the latest shipped SDK headers or binaries, with samples ranked last.